**Q: Our company runs Slack Enterprise Grid with several workspaces, and we paired only ours with Claude Tag. Someone from another workspace just got an answer from Claude in a channel we share with them. Is that expected?**

It's expected under one condition: no other Claude organization is paired on that Enterprise Grid. In that case, people from unpaired workspaces can also invoke Claude in a channel shared with your workspace.

They aren't exempt from your access controls, though. The restriction an Owner sets on who can use Claude applies to them too. That's **Restrict to your organization** on Team plans, which works outside Slack Connect channels, or **Restrict to roles with Claude Tag access** on Enterprise plans. Both are set on the **Advanced** tab of the **Slack** page.